Suppose an application built on Claude needs to reach two different outside services. Its server can connect to two separate servers, one per service, with each of them holding tools, prompts and resources. In Model Context Protocol (MCP) terms, the developer's server is acting as the MCP Client, and the two servers it connects to are MCP Servers.